With auto-updates blocked, a newer Claude Desktop version can be installed while the old one is still open, and an administrator may want the app to restart on its own to apply it. Third-party (3P) deployments do not do this unless it is turned on; other deployments follow Anthropic's rollout unless the setting is `false`. One risk is that the app does not come back up after closing. The boolean that controls this, from version 3.6556.1, is `installedUpdateEnforcementEnabled`.